Not everything in the TypeScript Agent SDK can be imported from `@anthropic-ai/claude-agent-sdk/core`, the entry normally recommended when an app bundles the SDK. An app that depends on an export left out of `/core` should take its imports from the package root, `@anthropic-ai/claude-agent-sdk`, and from the root only within that process. Two such omissions are the `InMemorySessionStore` class and the `getSessionMessages()` function.